Claude's answers in a comic book publisher's printing channel changed tone on Thursday, and the developer suspects that the guidance on the print tools was edited. The team's home-made record is a shared text file in which people are supposed to note such edits, and it has been empty for weeks.

Claude Tag already keeps a record. The print tools are a Bundle, a named set of access with optional instructions that is attached to Slack channels or workspaces. A change to a Bundle records events in the Claude Tag Activity Feed, so the feed is the place to look for Thursday's edit. The reference of Claude Tag Activity Feed events lists which events a Bundle change records.

Retrieving the Bundle by its `capp_` ID shows its current state. The Claude Tag API is in beta and available only to Claude Enterprise organizations.